The `/oauth/authorize` URL on `auth.claude.com` needs just `client_id` and `request_uri` once a Sign in with Claude (beta) back end has pushed its authorization request. In this Python code, `AUTH` is `"https://auth.claude.com"` and `par` holds the stored values from the push.

```python
from urllib.parse import urlencode

def authorize_url(par: dict) -> str:
    query = urlencode({"client_id": CLIENT_ID, "request_uri": par["request_uri"]})
    return f"{AUTH}/oauth/authorize?{query}"

redirect_to = authorize_url(par)  # answer the click with a 302 to this URL
```

The callback check, code exchange and ID token validation (Steps 2 to 4) use the stored `state`, `nonce` and code verifier.